`allowedWorkspaceFolders`, a setting on third-party (3P) deployments of Claude Desktop, gained several changes in v1.14271.0 on 2026-06-18. It began expanding `~` and environment variables such as `%APPDATA%` and `%OneDriveCommercial%`, so folder paths could vary per user. It also received a per-folder pre-select option, which made an administrator-configured folder appear as a ready chip when users started a new task. For administrator-configured folders, the release removed the "Create workspace folder?" prompt.